A data engineer runs pipelines under an automated identity and wants to see every Claude key that operates as that identity. A colleague asks for the opposite: keys tied to no person and no automated identity at all.

Both requests use `principal_ids[]` on the Claude API's List API Keys endpoint (`GET /v1/organizations/api_keys`, in beta). This query parameter is an array of strings, and it matches keys by the ID of the user or service account each key acts as. The engineer passes the service account's ID. The colleague passes an empty value, which matches keys acting as neither a user nor a service account:

```bash
curl -G https://api.anthropic.com/v1/organizations/api_keys \
    --data-urlencode 'principal_ids[]=' \
    -H 'anthropic-version: 2026-10-21' \
    -H "Authorization: Bearer $ANTHROPIC_API_KEY"
```